# Glossary: workload identity federation terms for Claude Admin API automation

Automated workloads such as CI jobs should not log in interactively to reach the Claude Admin API. They use workload identity federation (WIF), in which the SDK or `ant` CLI trades an identity token for an access token. These are the pieces.

**Federation rule.** The object that grants the access. For admin work it has `oauth_scope: org:admin`. This particular rule can only come from a human working in the Claude Console. Its ID starts with `fdrl_` and goes in `ANTHROPIC_FEDERATION_RULE_ID`.

**Target service account.** The account the rule points at, whose `organization_role` must be `admin`. Its ID starts with `svac_`. Naming it in `ANTHROPIC_SERVICE_ACCOUNT_ID` is optional.

**Organization ID.** The organization's UUID, supplied as `ANTHROPIC_ORGANIZATION_ID`.

**Identity token.** The workload's JWT. Give a path to it in `ANTHROPIC_IDENTITY_TOKEN_FILE`, or use `ANTHROPIC_IDENTITY_TOKEN` instead.

**Token exchange.** The step that turns the JWT into an access token. With the variables exported, a client constructed without arguments does this on its own and refreshes before the token expires.

**`jti` claim.** A claim found in some JWTs, GitHub Actions tokens among them. By default a JWT that has one is accepted a single time. The workload therefore writes a new JWT to the file ahead of each new process and each refresh.

**Federation profile.** An alternative to the environment variables for jobs that run several `ant` commands. It saves the access token from one command to the next, which makes it the better choice for such a sequence.